**Audience guide: serving your own users or governing your own organization**

Four Claude Platform capabilities from December 2026 divide into two groups by the people they serve.

**Outward-facing: for the customers of your product**

*Signing in with Claude* launched in beta on December 16, 2026. It suited a developer who wanted people to sign up or sign in to a connector, app, or website with their Claude account. The entry barrier was low, since the sign-in app could be created in the Claude Console without requesting access. Testing was limited to 10 test users, and the next step was publishing the app for review.

*Offering Enterprise Frontier Safeguards (EFS)* entered beta on December 17, 2026 and had a condition on each side. The company offering EFS had to be approved, and the customers receiving it had to be eligible.

**Inward-facing: for a Claude Enterprise organization**

*The Plugins API* left beta on December 14, 2026. An organization could use it to take inventory of its plugins, to publish new versions from its own pipelines, and to decide who can use each plugin.

*The tag breakdown in the Usage and Cost Analytics API* arrived on December 16, 2026. It reported usage and cost per tag, a cost code for instance, and counted projects as well as the chats and sessions that sit outside them. It was in beta and limited to eligible Claude Enterprise organizations.

Of the four, only the Plugins API was out of beta as of those dates. A travel-booking site that wants Claude account login belongs in the first group, while a finance team that splits Claude spending by cost code belongs in the second.